**Building a list of controls nobody has attested to**

Filtering Security posture results from the Claude Compliance API for `attestation` equal to `null` produces a misleading list, because the endpoint withholds certain attestations. On automatic controls it returns only accepted risks, so a control someone marked Completed or Failed looks just like an untouched one in that field. To find attestations of the kinds the response omits, consult the Activity Feed, which also records them.